# Configuring memory for a TypeScript worker built in a webhook handler

Some deployments of Claude Managed Agents (beta) construct an `EnvironmentWorker` inside a webhook handler instead of keeping one process running. The memory options work the same way there: `memorySyncIntervalMs` and `memorySyncDeletions` are set at the point of construction. The `ant` CLI worker offers no equivalent, because it always syncs with the 15-second default and deletions enabled.

## Step 1: write the interval in the right unit

TypeScript counts milliseconds, so ten seconds is `10_000`. A value copied from another language needs converting. Python expresses the same gap as `memory_sync_interval=10`, in seconds, and Go sets `MemorySyncInterval` to `10 * time.Second`.

## Step 2: do not use `null` to mean "default"

Passing `null` as `memorySyncIntervalMs` turns memory support off, as `None` does in Python and `-1` does in Go. Such a worker skips both the download and the sync. A session with attached stores then runs without them, although its system prompt continues to describe them to the agent. Use `null` only where the worker's sessions attach no memory stores.

## Step 3: pass the secret along

When your own code launches the worker, forward the work item's `secret` to it (the field is `Secret` in C# and Go). With memory support enabled, a work item that lacks the secret for a session with attached stores fails rather than starting without memory. The fix is to forward the secret. Disabling memory support would only leave the session without its stores.